Yesterday a project lead opened a Claude artifact to the whole company, yet the Slack-style notifier that Darnell wrote for his engineering team posted nothing. His code polls the Compliance API activity feed and listens only for `claude_artifact_published`.

That activity type covers publishing a new version of an artifact (and, for artifacts created outside a chat, saving it). It does not record changes to who can access the artifact. The feed reports those separately, as `claude_artifact_sharing_updated` activities.

Darnell's fix is to query the sharing type as well:

```
GET /v1/compliance/activities?activity_types[]=claude_artifact_sharing_updated
```

The notifier can then branch on each item's `type`: `claude_artifact_published` for publishes and saves, `claude_artifact_sharing_updated` for updated sharing settings. The `activity_types[]` filter cannot be combined with `exclude_activity_types[]` in the same request.